A developer who caches a book-length document in Claude API prompts will generally see the first token of a response arrive sooner. Would paying extra for a longer cache lifetime speed things up further? It would not, because both lifetimes behave identically where latency is concerned. What the longer one changes is whether the entry still exists for a follow-up sent beyond 5 minutes. These two lifetimes of Claude prompt caching are the 5-minute cache and the 1-hour cache.